Imagine an MCP (Model Context Protocol) tool that returns a chart as an image. A developer using the MCP connector wants Claude to get that chart and wants to find it in the response. Since a beta launch on December 18, 2026, both are possible: the image reaches Claude, and it appears in the response's `mcp_tool_result` block. The request needs the `mcp-client-2026-11-21` beta header, and the feature is called images from MCP tools.